Olu's travel-planning app started a long booking job on a Model Context Protocol (MCP) server. The job paused to ask which seat the traveler prefers, the traveler chose one, and Olu needs a way to deliver the answer to the running job.

In the MCP Tasks Extension (SEP-2663, created 2026-04-27, Final), the job is a task, and the client supplies input with the JSON-RPC method `tasks/update`:

```typescript
interface UpdateTaskRequest extends JSONRPCRequest {
  method: "tasks/update";
  params: {
    taskId: string;
    inputResponses: InputResponses;
  };
}
```

`taskId` identifies the task. `inputResponses` holds the answers, shaped per Multi Round-Trip Requests. The server's pending questions appear in the `inputRequests` field of a `tasks/get` response, and each key in `inputResponses` MUST correspond to a currently outstanding `inputRequests` key. Olu files the seat choice under the seat question's key. The current MCP specification is authoritative over SEP-2663, which records the design as accepted.